**Entering and leaving the Excel demo's Python environment**

Before using the Python environment that belongs to the Excel demo agent (the `excel-demo/agent` folder of anthropics/claude-agent-sdk-demos), a developer has to switch it on. The working directory matters: the command uses a relative path and is meant to be typed from the agent folder.

```bash
source .venv/bin/activate
```

Once the work with `openpyxl` or `pandas` is finished, leaving the environment takes a single word:

```bash
deactivate
```